A freelance journalist gets a tidy background briefing from Claude and has a nagging sense that one claim is off. So far his only method has been rereading it and going with his gut.

Anthropic's AI Fluency guidance offers more concrete ways to test AI output. He can ask for sources and then actually check them. He can pose the same question in several different ways and see whether the answers stay consistent. For document-based tasks, such as pulling findings from a report he supplied, he can ask the AI to quote directly from the source material instead of paraphrasing it. How much of this he does should depend on the stakes and on how verifiable the output is. The checks he performs can then be described in an AI diligence statement, the note that discloses AI's role and his verification process.